**My single Claude Managed Agents agent fills its context reading vendor reports before it ever writes the comparison. Would subagents help, and where would they hurt?**

That is a good fit. In a multiagent session (beta), each delegated piece runs in its own thread with a fresh context window, and only the subagent's report returns, so the coordinator's context stays small while large amounts of material get read. Two other cases pay off: researching several sources in parallel, and splitting work among specialists with narrow prompts and tool sets instead of one agent carrying every tool.

The poor fit is a small single-step task, such as reformatting the finished comparison table. Every delegation costs a round-trip and a re-briefing, so tell the coordinator in its `system` prompt to handle those itself.